# Handover note: the memory handler in our Ruby service

You are taking over the part of the Ruby service that talks to Claude's memory tool, the client-side tool that lets Claude keep files under `/memories` between conversations.

The Ruby SDK has no memory helper. Neither does Go, and PHP only wraps a handler closure in its generic `BetaRunnableTool`. That is why our code runs the tool-use loop by hand. When we send a request with the memory tool declared, the reply does not contain a finished operation. It ends in a `tool_use` block that asks for one:

```json
{
  "type": "tool_use",
  "id": "toolu_01C4D5E6F7G8H9I0J1K2L3M4",
  "name": "memory",
  "input": {"command": "view", "path": "/memories"}
}
```

Our code performs the operation, puts the outcome in a `tool_result` block, and sends the conversation back so Claude can continue. To choose the operation it reads `command` from `input`, the same dispatch that the Go, PHP, and Ruby example stores use.

Two things remain unfinished, both inherited from the example we started with. First, the store still lives in memory and has to be swapped for real storage. Second, the demonstration stores perform no path validation, and a production handler must refuse any path outside `/memories` to block path traversal. Please add that check before this goes live.

You will notice that a few of our result messages differ from Anthropic's recommended strings. That is allowed: Claude reads whatever text the `tool_result` holds. The freedom covers wording only. Every memory command, including `view`, `create`, `str_replace`, and `insert`, still needs an implementation.